A ticketing platform for small theaters runs its authorization server on Kubernetes. The team is adding registration through its connector in Claude and asks how that server proves that it speaks for the company's app.

For sign-up with Claude from a connector (beta), an OAuth app that is a confidential client requires a way for the authorization server to authenticate as the app. Options include a client secret, or client assertions from AWS, Google Cloud, or Kubernetes, so the theater platform can use assertions from Kubernetes.

Having the credential is half the job. Client authentication for the OAuth app in the Claude Console must also be set up so that it accepts the authorization server too, which deserves a check when the app already serves the main product.